**Uses of the MongoDB plugin for Claude**

The MongoDB plugin for Claude covers database work and coding help, according to its listing in the Claude plugin marketplace on claude.com. The listing names seven uses: connecting to databases, exploring data, managing collections, optimizing queries, generating reliable code, implementing best practices and developing advanced features. It closes that list with the words "and more", so the seven items are not presented as complete.